An object under `slab-manifest/` shows how writing and reading are kept apart in an Enterprise Frontier Safeguards (EFS) customer-held S3 bucket. The writer cannot touch it: `s3:PutObject`, `s3:AbortMultipartUpload` and `s3:ListMultipartUploadParts` cover just `slab/` and `media/` in `anthropic-ingest`, alongside `kms:GenerateDataKey` and `kms:Decrypt`. The reader can fetch it: `s3:GetObject`, `s3:GetObjectVersion` and prefix-limited `s3:ListBucket` and `s3:ListBucketVersions` cover all three folders in `anthropic-read`, with `kms:Decrypt` alone. Matching folders beneath `safeguards-data/` are included for both, and both use the bucket's key only through S3 (`kms:ViaService`).